**Claude Enterprise user here. An old Cowork task that worked on my laptop now opens read-only. Why?**

Check whether your admin has turned Cowork off. In the new Claude experience, where Claude Cowork and chat are merged, existing Cowork tasks normally open as before and can be continued. Enterprise plans add a condition for tasks that ran on your computer: Cowork must be on for your role and also for your organization. If an admin switches it off at either level, those tasks open read-only. Having it on for the organization alone is not enough when your role has it off, and the reverse is also true, so ask your admin about both.